**Q: I've run all the tools Claude requested in one response. What exactly do I append to `messages` before calling the Messages API again?**

Append two messages: Claude's response as an assistant message, then one user message with all the results. In Python:

```python
messages.append({"role": "assistant", "content": resp.content})
messages.append({"role": "user", "content": results})
```

`resp` is the response that held the `tool_use` blocks (Claude's tool calls), and `results` is your list of `tool_result` blocks. Every `tool_use` block gets one `tool_result`, matched through `tool_use_id`, and a call that failed gets one too. Keep them all in that single user message. Splitting them across several messages is a common reason Claude makes fewer parallel tool calls.